Ben, a hobbyist programmer, can start his Python weather tools by typing a command in a terminal. He wants Claude's desktop app to launch them itself and needs to know how to express that command in its settings.

Claude for Desktop launches Model Context Protocol (MCP) servers listed in `claude_desktop_config.json`. For a Python server run with `uv`, the entry on macOS or Linux looks like this:

```json
{
  "mcpServers": {
    "weather": {
      "command": "uv",
      "args": [
        "--directory",
        "/ABSOLUTE/PATH/TO/PARENT/FOLDER/weather",
        "run",
        "weather.py"
      ]
    }
  }
}
```

The key `"weather"` gives the server its name. `command` and `args` together tell the app to run `uv --directory /ABSOLUTE/PATH/TO/PARENT/FOLDER/weather run weather.py`. Ben swaps in the absolute path of his project folder, then saves and restarts the app. On Windows the path needs double backslashes or forward slashes, and on any platform `command` may need the full path to `uv`.